**Which Claude Enterprise groups and roles are off limits to Admin API writes?**

*I have `write:rbac_groups` and expected to rename our synced groups and edit a custom role's permissions. Am I missing a scope?*

No scope will unlock either change. Groups with `source_type: "scim"` were provisioned by your identity provider, which owns both their name and their membership, so edit them there.

Custom roles are managed in claude.ai organization settings, and the Admin API only reads them. With the `read:members` scope you can list them, as in this Python SDK example:

```python
client = anthropic.Anthropic()

roles = client.beta.organization.rbac_roles.list(limit=20)

for role in roles:
    print(f"{role.id}: {role.display_name}")
```

For other groups in a Claude Enterprise organization, `write:rbac_groups` does allow creating, renaming, deleting, and changing members.